Suppose a platform's handler works through its webhook notifications some time after they arrive. A customer's status under Enterprise Frontier Safeguards (EFS) could have changed again in that interval, so the handler looks up current data before doing anything. It fetches the user profile and acts on `programs.efs` (`Programs.Efs` for C# and Go), just as a scheduled status check would. The profile to fetch is the one identified by `data.user_profile_id` in the Claude Platform organization webhook event `user_profile.program_status_updated`.